**Q: Two worries about my always-on agent: what if the worker crashes halfway through, and what if a user fires off several messages in a row?**

Anthropic's guide "Building always-on agents" addresses both. For crashes, it recommends making the event inbox, the durable list of incoming events, the source of truth. A worker that is woken up should first pull the latest events from the inbox. If it dies mid-run, a new worker can then pick up the same event and retry. For bursts, the guide says the worker should batch pending events. Several consecutive messages from a user can be merged into a single run, so the agent only needs to reply once.